**Q: Before I install the Champion Kit plugin: does it add hooks or MCP servers, and does it leave export files lying around in my repo?**

The Champion Kit plugin for Claude Code adds no hooks and no MCP servers. It reads your repo and asks you questions. Some of its commands can read through tools you already have, such as `git`, the `gh` CLI, or your connectors, and those commands are written to ask first.

Exports don't land in your repo. They go to a new temp folder outside it, and the command deletes the files it made when it's done.